**How to run /entity-compliance**

The `/entity-compliance` command belongs to the corporate-legal plugin in Anthropic's anthropics/claude-for-legal repository and manages a tracker of entity filing deadlines. Its argument hint is:

```
[--init | --report [--days N] | --update [--from-report] | --sweep | --audit | --export [--format csv|table]]
```

**Step 1: context.** The skill tells Claude to begin by loading the `## Entity Management` section, which holds the entity table, jurisdictions and registered agent, from:

```
~/.claude/plugins/config/claude-for-legal/corporate-legal/CLAUDE.md
```

**Step 2: routing.** The flag selects the mode.

- No flag or `--init`: Mode 1 initializes the tracker from the entity table.
- `--report`: Mode 2 surfaces upcoming deadlines and overdue items.
- `--update`: Mode 3a updates status manually, and Mode 3b does so from an upload with `--from-report`.
- `--sweep`: Mode 3c goes through unknown or overdue items one by one.
- `--audit`: Mode 4 runs the full health audit.
- `--export`: Mode 5 produces a CSV or table export.

**Step 3: the tracker.** Claude is told to read and write:

```
~/.claude/plugins/config/claude-for-legal/corporate-legal/entities/compliance-tracker.yaml
```

**Step 4: the wrap-up.** After any update, Claude is to show a summary of changes and the next action.

Check that `CLAUDE.md` matches reality before relying on the results. Deadlines are computed against the state or country of formation or qualification recorded for each entity. An undisclosed foreign qualification, a dissolved entity, a jurisdictional re-domestication or an international filing managed by a local agent can mean the output does not apply as written. In that case the skill says to confirm with the registered agent or local counsel for that jurisdiction.